**Code review: "Add advisor checkpoint to all Opus agents"**

The pull request touches Python agents that use an Opus executor (the model doing the work) with the advisor tool, a beta Messages API feature (type `advisor_20260301`, header `advisor-tool-2026-03-01`) for consulting an advisor model mid-task. `OPUS_CHECKPOINT` holds Anthropic's checkpoint text for Opus executors.

```python
system_prompt = BASE_PROMPT + "\n\n" + OPUS_CHECKPOINT
```

**Changes requested: don't apply this everywhere.** The checkpoint exists for an Opus executor that under-calls the advisor, and it should go in only after we have seen skipped consults that would have helped. This PR cites no such runs.

**What we would be switching on.** The text has two paragraphs. The first routes design, architecture and risk questions to the advisor before answering when no file will be touched, because a response made of analysis or a recommendation gains most from a second opinion. Anthropic's alternative prompt for Claude Haiku 4.5 coding executors carries the same instruction, while the Opus wording explicitly excuses simple factual lookups and arithmetic. The second paragraph, also shared with that Haiku prompt, is the Hard rule: an advisor call must come before the task's first `write_file`, `edit_file` or state-changing bash call, in that turn or a previous one. One-line edits are included. Read-only `ls`, `cat`, `grep` and `find` are excused.

**Expected result.** In Anthropic's testing of a close variant, measured before the read-only exemption was added, tasks prone to under-calling gained roughly 7 to 10 percentage points in pass rate. Opus then over-called where the first step required no planning, and a mixed workload came out roughly flat. Please attach transcripts showing missed consults and limit the change to the workload that shows them.